**Exclusive end indices across all Claude citation formats**

An exclusive end index marks the first position after a cited range, and every location format in Claude API citations uses one. The starting count differs by format:

- Character indices, used for plain text documents, count from 0.
- Content block indices, used for custom content documents, count from 0 within the document's `content` list.
- Page numbers, used for PDFs, count from 1.

A character range of 20 to 36 thus includes character 20 and stops at 35.